Admin API support for signing a member out of Claude everywhere shipped in beta on November 5, 2026, for Claude Enterprise (claude.ai) organizations. The request was used with a beta header. It left membership intact: the person stayed in the organization and was able to sign in again afterward. The request also had limits, since there were things it did not end, despite the word "everywhere" in its name.